# Reading a Code Modernization verdict: a decision guide

In the Code Modernization plugin for Claude Code, `modernize-verify` assigns each module a single verdict, calculated by `scripts/proof_pack.py`. The cases below cover what a reviewer may find.

**The verdict is NOT PROVEN.** One of three things happened: nothing ran, something differs between old and new, or a test fails.

**The verdict is PARTLY PROVEN.** Read the list of what is missing. Ask whether the old system can run where the work is done. For a mainframe program or a production-only system that cannot, the plugin can check old behavior only against recorded outputs, and no verdict above PARTLY PROVEN is possible.

**The verdict is PROVEN.** Look at how the outputs were compared. When legacy code runs, a script compares old and new output byte for byte on the same inputs. The result names every masked field, and masking is limited to values that must vary, such as timestamps and generated ids. Floating-point values may have been compared within a declared tolerance, and any difference a person accepted appears with its reason.

**A rule reads "named, not run".** A P0 rule, the plugin's label for a critical business rule, needs a test that both executed and passed. This label means only a skipped or pending test names it.

**A folder has no verdict.** A test folder that contains no code of its own is classed as tooling.

**An item is waiting for a person.** Open questions, exit criteria and the sign-off stay unticked until someone decides them.

**An earlier run looked better.** That result does not carry forward, since each verdict is recalculated from present evidence every time.